A chat feature feels continuous to its users only when the model can see what was said before. For apps built on Claude Platform, that continuity comes from resending: the entire conversation so far travels to Claude together with every new message. The reason lies in how the Claude API works, since it keeps no memory of previous messages. An app that wants Claude to follow a multi-turn chat therefore has to supply the full conversation itself on every turn.